**Does it matter what I call my Claude Code plugin marketplace? I was going to leave it as something generic like `my-marketplace` and push.**

It matters, and the time to settle it is before you push the directory to a git host. A Claude Code user can't have two marketplaces with the same name, so a generic name risks clashing with a marketplace from another author. Set the top-level `name` in `.claude-plugin/marketplace.json` to something other authors are unlikely to pick.

Your users will see that name often, because a plugin's install id has the form `<entry-name>@<marketplace>`. Also avoid the exact official marketplace names, such as `claude-plugins-official`. Those pass `claude plugin validate`, but Claude Code refuses them when the marketplace is added.